**Limiting Claude's browser use to approved domains in an Enterprise plan**

An Enterprise admin who wants Claude in the browser only on approved domains has two controls, according to Anthropic: turning the product on and restricting it to those domains. The product is Claude in Chrome, whose side panel is now a Claude Cowork session. Its starting state on Enterprise plans is off, and enabling it is an admin's action.